An inventory spreadsheet at a vending-machine operator lists every third-party artifact that enters the cluster, along with who checks it. A new row is needed for the software that connects claude.ai to the restocking server.

A Claude Enterprise MCP tunnel release needs three rows, all signed by Anthropic's release workflow:

```text
us-docker.pkg.dev/anthropic-public-registry/charts/tunnel
us-docker.pkg.dev/anthropic-public-registry/images/tunnel-gateway
us-docker.pkg.dev/anthropic-public-registry/images/tunnel-client
```

The first is the Helm chart, the second is the proxy image, and the third is the tunnel client image.

The "checked by" column can't name the deployment tooling, because Helm, Argo CD, and Docker don't check these signatures. The engineer verifies all three with cosign 3 or later, and repeats the check ahead of every install and every upgrade.